**Q: Where did routines go in Claude Code? `/schedule` now talks about a "cloud scheduled task".**

The wording changed. Claude Code 2.1.332 (November 25, 2026) switched to the term "cloud scheduled task" in place of "routine" or "cloud schedule" in three places: the `/schedule` command, permission prompts, and the cloud offer that `/loop` makes. If your notes or a teammate mention a routine or a cloud schedule, they are using the older terms for what those screens now call a cloud scheduled task. The `/routines` command still worked after the change, so you can keep typing it.